No deadline gets added to the register beyond those already held in a connected IP management system: that is the rule when the IP Counsel plugin (`ip-legal`) sets up a portfolio for a team using Anaqua, CPA Global or a similar system. Because that system is treated as authoritative, Claude is instructed to fetch the portfolio via its integration and keep the register as a mirror. The instruction comes from Mode 1 (Initialise) of the `/ip-legal:portfolio` skill in Anthropic's claude-for-legal repository.